A single character is what changes in an older model's ID when code moves from Claude Models on Google Cloud (Anthropic managed) to Claude Models on Google Cloud (Google managed). The change concerns only models earlier than Claude 4.6. Find the snapshot date at the end of the ID, such as `20251001` in `claude-haiku-4-5-20251001`, and turn the hyphen in front of it into `@`. For Claude Haiku 4.5, the result is `claude-haiku-4-5@20251001`.